**Worked example: the end-of-run summary for a Claude Managed Agents workflow**

A reporting job must print, for one Claude Managed Agents session, how a workflow run went and which threads belonged to it. The session produced these events, shortened here:

1. `workflow_run.created`, then `workflow_run.status_running`
2. `workflow_run.phase_started`
3. `session.thread_created`, `workflow_run_id` equal to the run's id
4. `workflow_run.phase_ended`
5. `session.thread_created`, thread name `anthropic.advisor`, `workflow_run_id` `null`
6. `session.thread_created`, another name, `workflow_run_id` `null`
7. `workflow_run.status_idle`
8. `workflow_run.status_ended`
9. `workflow_run.error`

**Progress.** Lines 1 and 7 follow the run from creation through running to idle. The pair on lines 2 and 4 opens and closes one phase, so the summary says "1 phase".

**Threads.** One event type announced three different things. Line 3 is a thread that the run created, as its `workflow_run_id` shows. Line 5 marks the start of an advisor consultation, recognizable by the name `anthropic.advisor`. Line 6 is a subagent thread spawned in the multiagent session. Because advisor and subagent threads both have a `null` `workflow_run_id`, the name is what separates them. The run is credited with one thread.

**Outcome.** The job takes `result` from line 8, since `workflow_run.status_ended` is the event that carries it.

**The error.** Line 9 cannot be classified by its type alone. `workflow_run.error` covers an error of a run and also a start that the server refused. The summary therefore prints it under "run error or refused start" and leaves the recorded `result` unchanged.